# Decision Guide: When Something Is Missing in a Morning Plant Pulse Run

`morning-plant-pulse`, a skill in Anthropic's Claude for Manufacturing plugin, builds a production report overnight from a plant's exports and publishes it to the site's dashboard. The questions below trace its instructions to Claude when an input or tool is unavailable.

**Did last night's export land?** If it did not, the run goes ahead and the gap is reported prominently. Yesterday's data is never silently reused. The day's record is stored as `data_complete: false`, and the trend shows a gap rather than a zero. If just one line's export is absent, the report covers what arrived and names what did not.

**Are the reason codes heavily "Other"?** That is a coverage problem, and it is reported as a finding of its own instead of being smoothed over.

**Are the `Artifact` and `ArtifactData` tools present?** The check happens on every run, because the skill regards publishing from an unattended, scheduled session as unverified. Without the tools the run falls back, and it never claims that a scheduled run published.

**Did the publish return a URL?** If so, the full page is on the dashboard. The reply is then a summary of about 150 words, 200 at most, plus a line per day record with its key, `data_complete`, any gap and whether it was stored. If not, the full page is saved as `pulse-output/operations-<site>-<YYYY-MM-DD>.html` and the reply names that path.

**Can a file be written at all?** With neither a file nor a publish, the full page is printed in the reply. Separately, a request that picks or skips sections receives those sections in full in the reply.

**Is code execution available?** With it, the short Operations page is produced as a file and never pasted; the reply gives its path and its decisions, one line each, above the last line. Without it there is no short page, which the reply notes in one line.